Checksums and signed commits are the two tools an organization uses for integrity verification of Agent Skills. A checksum is computed for each Skill that has been reviewed and is then verified at deployment time, which confirms that the files being deployed match the files that were reviewed. Signed commits apply to the repository where the Skills are stored, and their job is to ensure provenance, meaning where a change came from.